**When `taskId` is missing from a todo update**

An application watching todo updates in the Claude Agent SDK can receive a call whose input holds `id` or `task_id` where it expected `taskId`, or `active_form` in place of `activeForm`. Claude Code maps those keys to the canonical names before running the tool, but your code sees the input exactly as the model produced it. Falling back across the possible names handles this for `TaskUpdate` blocks. TypeScript can use `input.taskId ?? input.id ?? input.task_id`, and the Python equivalent is:

```python
task_id = (
    block.input.get("taskId")
    or block.input.get("id")
    or block.input.get("task_id")
)
```